**Q: Which compaction-related error codes does the Claude Messages API define? I want the complete list.**

There are nine compaction error-details objects, and each has an `error_code` field holding one fixed string:

| Object | `error_code` |
|---|---|
| `CompactionBlockAmbiguousErrorDetails` | `compaction_block_ambiguous` |
| `CompactionBlockMisplacedErrorDetails` | `compaction_block_misplaced` |
| `CompactionContentMismatchErrorDetails` | `compaction_content_mismatch` |
| `CompactionIncompleteTurnErrorDetails` | `compaction_incomplete_turn` |
| `CompactionNothingToSummarizeErrorDetails` | `compaction_nothing_to_summarize` |
| `CompactionSignatureInvalidErrorDetails` | `compaction_signature_invalid` |
| `CompactionTooManyToolReferencesErrorDetails` | `compaction_too_many_tool_references` |
| `CompactionToolChangesMismatchErrorDetails` | `compaction_tool_changes_mismatch` |
| `CompactionUnavailableErrorDetails` | `compaction_unavailable` |

Every code starts with `compaction_`, and each one is the snake_case form of its object's name without the `ErrorDetails` ending.